**Q: Any way to make Claude Opus 4.6 write faster? Willing to pay.**

Fast mode addresses exactly that trade. It launched on February 7, 2026 in research preview for Claude Opus 4.6, and you control it through the `speed` parameter on the Claude API. Output token generation is up to 2.5x as fast, and it is billed at premium pricing.

Note that 2.5x is an upper bound, and the speedup concerns the generation of output tokens. Access at launch was also limited: it went through a waitlist. Confirm that your account has access to fast mode before you plan a feature around the `speed` parameter.